**Reviewing a teammate's eval harness for our Claude API app tomorrow. If I only have time to hunt for one class of bug, which one?**

Hunt for conflation. The harness is the code around the model call, and its central failure mode is letting something the model didn't do land in the same column as a real model result. An infrastructure error, a truncated response, a broken tool and a retry delay are all such non-model artifacts. Once one of them shares a column with real results, the eval attributes to the model something that belongs to the plumbing. Go through the results column by column and ask what else, besides model behavior, can end up there: a failed request in the score, for example, or retry waiting time in a timing figure.